Sofia runs a small note-taking service with no separate storage system and no way to sign links. Her MCP server, listed as a Claude connector, already authenticates users by token, and she would like it to accept attachments itself.

Claude's file transfers (the experimental MCP extension `io.modelcontextprotocol/files`) allow this. A target, the object that says where Claude sends or gets one file, can set `credentials` to `"include"` when its URL has the same scheme, host, and port as the connector's address. Claude then transfers the file with the `Authorization` header that it sent on the tool call. Sofia must name a URL that her MCP server's own application serves, because another application on the same host would receive the user's token. She must also check that the token belongs to the user she issued the target to. Claude refuses `include` targets for some connectors.